"Confirm Lifecycle Order", step 3 of the Meeting SDK Web Client View runbook in the Zoom plugin (Anthropic's knowledge-work-plugins repository), gives four stages in sequence. First, initialize the SDK and register event handlers. Second, authenticate the SDK session/token. Third, join or start the meeting or webinar with credentials appropriate to the role. Fourth, handle in-meeting events and updates to network and media state.